A colon in a server name, as in `localhost:8080`, is one thing that can make Claude Opus 5.6 fail a request with a 400 error whose text gives the naming rules. By contrast, `example-mcp` passes, as do other short names limited to ASCII letters, digits, hyphens and underscores. Names of any other form can be verified with one test request. These rules cover server names used with the MCP connector.